**Q: Batch has ended. How do I tell which Claude answer belongs to which input? (Message Batches API, Python SDK)**

Use `custom_id`, the label that you gave each `Request` when you built the batch. It comes back on every result, so it makes a natural dictionary key:

```python
results = {}
for result in client.messages.batches.results(batch.id):
    if result.result.type == "succeeded":
        msg = result.result.message
        results[result.custom_id] = next((b.text for b in msg.content if b.type == "text"), "")

for custom_id, answer in sorted(results.items()):
    print(f"{custom_id}: {answer}")
```

The loop checks `result.result.type` first, and reads the message from `result.result.message` only when the type is `"succeeded"`. A request labeled `classify-2` is then found at `results["classify-2"]`. Results of type `"errored"`, `"canceled"` or `"expired"` are skipped by this code, so their IDs will be missing from the dictionary.